Song-title suggestions in a music-practice app come with a dial from "safe" to "wild", wired to Claude's sampling settings. Before renewing the feature for another year, the product owner asks which models the dial can rely on.

On Claude API version `2023-06-01`, Claude Opus 4.6, Claude Sonnet 4.6 and Claude Haiku 4.5 accept `temperature`, `top_p` and `top_k`. Claude Opus 4.5 accepts them as well until it retires on 2027-01-22, so a dial built on that model has an end date.

With the `anthropic` Python SDK 1.x the value travels in `extra_body`, because the three arguments have left the method signatures:

```python
client.messages.create(..., model="claude-sonnet-4-6", extra_body={"temperature": dial_value})
```

The list holds for `2023-06-01` only. API version `2026-10-21` rejects the three parameters on every model, these four included.